Score losses of 3.0 points on an internal physics set and 4.1 points on average on DRACO research tasks are the reason to run your own evaluation before pushing a Claude agent to hurry. The DRACO figure comes from one Claude Opus 5.5 agent at `medium` effort. Anthropic recorded both drops with the same pair of changes: a running display of time spent, included with each request, and a note that time matters, which belongs in either the system prompt or the opening `user` message. This pair is the elapsed-time technique.